One team at an insurance software vendor sends very long documents to a model. Another runs a bug-fixing agent that already reuses its repeated prompt text. Their manager asks what savings each might look for. Anthropic's runs of `/claude-api cost-optimize`, the Claude Code cost audit for Claude API applications, covered similar cases with Opus 5.5 as the baseline. As reported in "Reducing cost and improving performance with Claude Platform," OfficeQA Pro cost fell ~72% with no significant change in the score after the command applied the Batch API and trimmed oversized documents to their most relevant sections. On SWE-bench Verified, prompt caching was already applied, so savings came from setting effort (how hard Claude works) to medium and constraining the agent's output to a few concise sentences. Together these reduced cost ~24%.